**Worked build: a travel-planning assistant on Claude, written in C#**

Suppose an assistant should look up current information, use Claude's memory tool, know which user it serves and hand back an itinerary file. With the Anthropic C# SDK, all four parts are non-beta, so messages go through `client.Messages.*`.

First comes the user. `client.UserProfiles.Create(...)` returns a profile, and its id is stored for later requests. `client.UserProfiles.Retrieve(id)` and `client.UserProfiles.List()` read profiles that already exist.

Next is the planning call, which carries the stored id in `UserProfileID` and wraps each tool in a `ToolUnion`:

```csharp
using Anthropic;
using Anthropic.Models.Messages;

AnthropicClient client = new();

var message = await client.Messages.Create(new MessageCreateParams
{
    Model = "claude-opus-5-6",
    MaxTokens = 1024,
    UserProfileID = profileId,
    Tools =
    [
        new ToolUnion(new WebSearchTool20260318()),
        new ToolUnion(new MemoryTool20250818()),
    ],
    Messages = [ new UserMessageParam { Content = "Plan three days in Lisbon." } ],
});
```

`MemoryTool20250818` is the memory tool. `WebSearchTool20260318` is the web search variant with dynamic filtering, intended for Claude 4.6 and later models, including Fable and Mythos. The line changes to `WebSearchTool20250305()` if the assistant is pointed at an older model, moved to Vertex, or run on a Foundry deployment hosted on Azure.

The itinerary file comes from Agent Skills. That request uses `CodeExecutionTool20260521` and a `ContainerParams` whose `Skills` list contains `SkillParams` objects, written `Skills = [new SkillParams { ... }]`. To get the bytes, the application passes the output's file id to `client.Files.Download(fileId)` and calls `ReadAsStream()` on the response.